Zero data retention (ZDR) does not apply to Claude Managed Agents (beta), including sessions that work with GitHub repositories. One exception exists: self-hosted Managed Agents under Legacy ZDR. A Managed Agents session is a stateful resource, and its transcript stays stored until you delete it.